**Q: My repo has a CLAUDE.md inside one of its subfolders. I started Claude Code, ran `/context`, and that file isn't listed under memory files. So Claude Code doesn't support nested ones?**

A: Claude Code does load them, and the absence you see is expected. Subdirectory `CLAUDE.md` files load on demand rather than at session start, so they don't appear in the `/context` breakdown, which is the category-by-category view of what occupies the session's context window. A missing entry for a subdirectory file therefore isn't evidence of a broken setup.

For any other memory file that is missing from the breakdown, check its location against Claude Code's rules for how `CLAUDE.md` files load.